Whether a hard task comes with a precise specification or with several tangled threads and no plan, Claude Fable 5 handles it better than Claude Opus 4.8. When it must work out what to do next on a complex, multithreaded request, it does so well, which is its improvement in navigating ambiguity. When the problem is complex but well specified, it more often gets the result right on the first attempt, known as first-shot correctness. Early testers described systems implemented in a single pass where days of iteration had been needed before.